Three token numbers in Claude Code answer three different questions, and a mismatch among them is expected. Output for the whole session is added up under `Usage by model` in the `/usage` Session block. The size of your context is the count that verbose mode adds. Output from only the turn now in progress is the live, approximate number beside the spinner, the spinner token count.